**Q: We've made several flowcharts with Claude, and our procedures shift often enough that the diagrams go stale. What's a good setup for keeping them current?**

Create a dedicated Project in Claude for process mapping. Then upload two kinds of material to its Project Knowledge, the place where you add documents for that Project: your process documents and your flowchart standards. With that in place, Claude maintains context on your existing diagrams and conventions for conversations in the Project. The flowcharts can then work as living documentation that changes along with your organization, where a one-off diagram would remain a static snapshot.